**Q: New to this. People keep telling me to "write an eval" for my Claude chatbot. What pieces does that actually involve?**

An eval for a Claude-powered app has three parts:

1. **A set of input examples.** For your chatbot, these are the user messages you care about handling well.
2. **A way to run the app against each input.** This runner is usually a plain Python script, though it can be whatever fits your stack.
3. **A way to grade each output.** The grader scores what the app produced for each input.

Together they let you measure whether the app is working and whether a change, such as a rewritten prompt, helped. The `claude-api` skill's `/claude-api build-eval` command builds all three with you through an interview.